# Questions and answers: which Claude Code setting wins?

**Why can one behavior have several controls?**
Claude Code exposes model selection, authentication, request routing and feature toggles through environment variables, and many of those behaviors are also configurable with a settings file field, a CLI flag passed at launch, or an in-session command like `/model`. When two controls disagree, the winner depends on the feature.

**`ANTHROPIC_MODEL` is set and my settings file has a `model` key. Which is used?**
The variable. Claude Code falls back to `model` only when `ANTHROPIC_MODEL` is unset. `CLAUDE_CODE_AUTO_CONNECT_IDE` and the `autoConnectIde` key relate in the same way. The order differs per key, so these two pairs don't predict any other.

**Can I still switch models while `ANTHROPIC_MODEL` is set?**
Yes. The `--model` flag and the `/model` command both override that variable.

**Do flags and commands always beat variables, then?**
No. Effort runs in the opposite direction: `CLAUDE_CODE_EFFORT_LEVEL` overrides both `--effort` and `/effort`. If either appears to do nothing, check whether that variable is set.

**What if a variable comes from a shell profile I can't edit?**
Settings files can assign a variable but can't delete one. The workaround is an empty string under the `env` key. For a leftover `CLAUDE_CODE_USE_VERTEX`:

```json
{
  "env": {
    "CLAUDE_CODE_USE_VERTEX": ""
  }
}
```

Claude Code regards the empty value as unset when selecting a provider. Subprocesses still receive the variable with an empty value.